Twice a month, a developer at a theater ticketing company opens a YAML file in one window and claude.ai in another, then edits Claude's behavior channel by channel until Slack matches the file. The Claude Tag API (beta, Claude Enterprise organizations only) lets a script do this in three steps:

1. Key the file by Slack's own IDs, find each channel by them, and set up any that's missing.
2. Compare the values that each channel stores with the file.
3. Send the settings that differ, and clear undeclared ones with `null`.

Step 3 has two exceptions. The reply mode can't be cleared, so it's sent only when declared. If an environment is refused with `runner_pool_restricted`, resend the other settings and tell an organization owner.

Review the changes before each run, because a sync can end Claude's running sessions or let Claude answer where it didn't before.